# Worked Example: A Quarterly Business Review Skill for Claude

An operations manager prepares a business review every quarter and wants Claude to follow her method. She decides to build a skill, a reusable playbook for Claude, by conversation.

**Opening.** She starts a new chat and types, "I want to create a skill for quarterly business reviews." Not knowing what else belongs in such a skill, she asks Claude for guidance.

**Materials.** To show her approach, she uploads a presentation layout, a past review that she is proud of, the company's brand guidelines and a CSV lookup table that she references. She also names the connected tool that Claude should use.

Files like these matter when instructions alone aren't enough. A Claude skill can carry brand assets such as fonts, logos and color palettes, reference documents such as policy guides and database schemas, templates, data files and media files. She doesn't have to sort them herself, because Claude determines whether guidance goes into the instructions or gets bundled as a reference file.

**Repeatable operations.** She describes cleaning the quarter's figures, running the same calculations, charting the results and applying formatting. Scripts in a skill can handle data work and document work of this kind. They can also cover integrations, such as fetching data from external sources, and media processing of images, video and audio.

**Build.** Opening the steps Claude took, she sees it load a skill-creator skill, which guides it toward best practices for structure. Claude creates `SKILL.md`, the instruction file required in every skill, and organizes her uploads. It generates code for the operations that must happen consistently, then packages everything into a single skill file.